A pull request for a zoo's exhibit-sign writer updates every Claude call under one subfolder, yet the reviewer notices that nothing at the top of the repository changed. The author replies that the task named only that subfolder.

The reviewer has a point. In a 0.x to 1.x upgrade of `anthropic`, the Python SDK for the Claude API, dependency manifests and lockfiles at the project root are in scope whenever any code beneath them is. The files in question are:

- `pyproject.toml`
- `requirements*.txt`
- `setup.py` / `setup.cfg`
- `Pipfile`
- `uv.lock`
- `poetry.lock`

Their `anthropic` entries are the pins that have to change along with the code. Whichever of these files exist in the sign writer's root belong to the upgrade, and the person confirming the scope should state that up front so the root-level edits come as no surprise.